`{build-report.mjs,lib/}` denotes the full eval report viewer of the claude-api skill: the script `build-report.mjs` plus its `lib/` directory, about 1 MB together. When a user of `/claude-api build-eval` wants a self-contained eval, this pair can be bundled into the committed eval directory. There is one condition. The full viewer is offered only when those files are on disk. The 15 KB `build-report-lite.mjs` is the builder otherwise copied for that purpose.